**I've always treated 110% net retention as top of the class. Does Anthropic's unit-economics skill grade it that way?**

It sets the bar higher. The unit-economics skill in the private-equity plugin of anthropics/financial-services rates net retention (NDR), the percentage of beginning annual recurring revenue retained including expansion, as best-in-class above 120%, good above 110% and concerning below 100%. Passing 110% earns the "good" rating, and the top tier starts only above 120%. Gross retention, which excludes expansion, has its own scale in the skill: best-in-class above 95%, good above 90% and concerning below 85%.